In the TypeScript SDK, `AnthropicBedrockMantle` is the client for Claude in Amazon Bedrock, the Messages API on the `bedrock-mantle` endpoint. It is exported by `@anthropic-ai/bedrock-sdk`, and its constructor takes an options object with `awsRegion`. Await `client.messages.create` with `model`, `max_tokens`, and `messages` to get a response.

```typescript
import { AnthropicBedrockMantle } from "@anthropic-ai/bedrock-sdk";

const client = new AnthropicBedrockMantle({
  awsRegion: "us-east-1"
});

const message = await client.messages.create({
  model: "anthropic.claude-opus-5-5",
  max_tokens: 1024,
  messages: [{ role: "user", content: "Hello, Claude" }]
});
```